Frost warnings for orchard owners are written by a small Python script that starts like this on Claude Models on Google Cloud (Anthropic managed):

```python
from anthropic import AnthropicGoogleCloud

client = AnthropicGoogleCloud()
```

The author is moving it to Claude Models on Google Cloud (Google managed) and tries renaming the class while leaving the parentheses empty. The replacement needs more than a rename. The Google managed client in the Python SDK is `AnthropicVertex`, and this code passes it a project ID and a region at creation:

```python
from anthropic import AnthropicVertex

project_id = "MY_PROJECT_ID"
region = "global"

client = AnthropicVertex(project_id=project_id, region=region)
```

Put your own Google Cloud project ID in place of `MY_PROJECT_ID`. The region value `"global"` selects the global endpoint, which sends requests to any region with available capacity. The class comes with `pip install -U "anthropic[vertex]"`.